**What the `Pending wakeup cancelled` notice means in Claude Code**

Seeing `Pending wakeup cancelled` confirms that you stopped a self-paced loop, meaning a `/loop` whose interval Claude picks after each iteration. Two keys lead there. While the loop is waiting for its next iteration, press `Esc` with the prompt empty. Alternatively, press `Ctrl+C` when Claude is idle. The second key has an exception: inside a background session you've attached to, `Ctrl+C` doesn't stop the loop, so use `Esc` there.